**My check for `credential_exposure` never matches, and the response says `credential-exposure`. What's going on?**

Look at whether your request sends the `ce-plugins-2026-09-01` beta. In the Claude Enterprise Plugins API, `content_scan.reason` names the main concern when a plugin's scan assessment is `warn` or `fail`. Requests carrying that beta get these values spelled with hyphens where the standard values have underscores, so `credential_exposure` arrives as `credential-exposure` and `guardrail_tampering` as `guardrail-tampering`.

If your code might handle either kind of response, normalize before comparing. This Python helper also tolerates a `null` reason, which occurs when the scan reported none:

```python
def normalize_reason(reason):
    return reason.replace("-", "_") if reason else None
```